**The opening plan shows up, then long silences**

Office workers use a spreadsheet add-in whose Claude Opus 5.6 agent writes and repairs macros. Its panel shows the agent's plan and a few one-line notes, yet the fuller explanations never appear. The developer suspects the prompt and keeps rewording it.

The cause is more likely the rendering code, which keeps only `text` blocks from the Claude API response. With Claude Opus 5.6, the plan and most brief updates do come as `text` blocks, which is why they show. An update that runs past a sentence or two comes as a progress-update `thinking` block instead, and those blocks are empty by default.

To see the longer updates, the add-in sends `thinking: {"type": "adaptive", "display": "updates"}` with the `thinking-display-updates-2026-08-18` beta, which fills each such block with a summary. It then also displays any `thinking` block that has text.